**Catching a literal `${...}` in a managed MCP server**

A managed MCP server can contain a `${...}` placeholder that Claude Code sends exactly as it is written. Since December 1, 2026, an administrator has had a way to notice this when the gateway starts: Claude Code 2.1.334 improved the Claude apps gateway so that it warned about such a placeholder at startup.